Engineers at a car-sharing company type requests into a small web form, and the backend forwards the text to a code-review agent. The developer's first draft puts the typed sentence straight into the message as a bare string.

A Claude Managed Agents `user.message` event has a different shape: its `content` is an array of content blocks. A plain sentence becomes one block, an object with `type: "text"` and the words in `text`, wrapped in that array. The event then goes inside the `events` array of `client.beta.sessions.events.send`. In TypeScript, a request to look over the login code is sent like this:

```typescript
await client.beta.sessions.events.send(session.id, {
  events: [
    {
      type: "user.message",
      content: [{ type: "text", text: "Review the auth module" }],
    },
  ],
});
```

If the backend also reads the reply live, it opens the event stream before sending, because the stream delivers only events that occur after it opens.